**Validating a marketplace repository without the beta header**

A request that checks a GitHub plugin marketplace for claude.ai can skip the beta header, provided it includes `anthropic-version`. That version header becomes mandatory whenever the beta header is absent. The endpoint is Validate Plugin Marketplace Repository (`POST /v1/organizations/plugin_marketplaces/validate_repository`) in the Plugins API for Claude Enterprise organizations, and the optional beta header it still accepts is `anthropic-beta: ce-plugins-2026-09-01`.